An input bill of $2,860 USD and an output bill of $750 USD add up to $3,610 USD for one month of text moderation through the Claude API. The workload is 1 billion posts, each 100 characters long, which Anthropic estimates at 28,600 MTok (million tokens) in and 1,500 MTok out. Input is priced at $0.10/MTok and output at $0.50/MTok. The model behind those rates is Claude Haiku 5.5. A real deployment might end up paying a different amount, since the figure is only an estimate.